**Is archiving a safe way to keep a reference copy of an old `wag` credential's settings?**

It isn't. Once a `wag` credential is archived, three of its fields have no value: `scope`, `aud_tenant` and `issuer` (`Scope`, `AudTenant` and `Issuer` in the C# and Go SDKs). These hold the requested OAuth scopes, your account identifier on the authorization server, and the URL that identifies your organization.

This matters because workload authorization grants, a beta, by-request feature of Claude Managed Agents, make the `auth` fields immutable. Changing one means archiving or deleting the credential and creating another, so you need the old values at the moment they disappear. Save them first. This is an `auth` object while the credential is still active:

```json
{
  "type": "wag",
  "mcp_server_url": "https://mcp.example.com/mcp",
  "aud_tenant": null,
  "scope": "tickets:read",
  "issuer": "https://identity.anthropic.com/issuers/iss_abcdefghijklmnopqrstuv"
}
```